claude.ai/directory is the address Anthropic gave on July 14, 2025 for its directory of recommended tools that connect to Claude. A user clicks "Connect" on a tool to authenticate, or clicks "Install" when the tool is a desktop extension, and Claude then gains access to the user's work context. Anthropic also pointed to a second page, anthropic.com/partners/mcp, where featured tools can be browsed.